A monthly invoice of $0 is what a verified research group sees on the Claude Team plan for scientists when it has no Premium seats. During the 12 months of discounted pricing, a lab of ten people that has not chosen the $15 Premium seat for anyone is billed nothing each month. The reason is that all ten hold the seat type priced at $0 per user per month, the Standard seat.